`"role": "system"` is a valid role for an entry in the `messages` array of the Claude Messages API on supported models, including `claude-opus-5-6`, `claude-sonnet-5-6` and `claude-opus-4-8`. Such an entry is called a mid-conversation system message. Its `content` accepts the same two forms as a `user` or `assistant` turn: a plain string or a list of content blocks. Claude applies the instruction from that position in the conversation onward.

```json
{
  "role": "system",
  "content": "From now on, write all SQL as parameterized queries."
}
```